`revoked_by_app_owner` is the reason recorded when the app owner ends a connection in Claude Platform OAuth linked billing (beta), whether the owner's organization or its back end unlinked the customer. Its counterpart, `revoked_by_admin`, covers the customer's side: a member of the customer's organization with the Admin or Billing role unlinked the app. Both are example values of `last_revoked_reason.type`, which `GET /v1/user_profiles/{id}` returns for a `disconnected` user profile. A connection here means the record tying the customer's Claude organization to that profile.